**Q: I have audio archives sitting in S3 that I want transcribed through Zoom. I assume the Zoom plugin makes me bring in the REST and webhook skills for that as well?**

No, both are optional there. In the partner-built Zoom plugin in Anthropic's knowledge-work-plugins repository, the `zoom-general` skill describes this as the Scribe Transcription Pipeline: transcribing uploaded files or S3 archives with Zoom AI Services Scribe, either in fast mode or as batch jobs. The skill it needs is `scribe`. It lists `zoom-rest-api` and `zoom-webhooks` only as optional additions. The scenario links to `use-cases/scribe-transcription-pipeline.md`.